py-spiffe is a Python SPIFFE library whose `JwtSource` fetches a JWT-SVID (identity token) from the Idira Secure Workload Access (SWA) Agent. For a workload that reaches the Claude API through Workload Identity Federation with a token provider, a function that fetches the token, py-spiffe can be used to check the claims. Set `SPIFFE_ENDPOINT_SOCKET` to the agent's socket, then run this where the workload runs:

```bash
python3 - <<'PY'
import base64, json
from spiffe import JwtSource

with JwtSource() as source:
    svid = source.fetch_svid(audience={"https://api.anthropic.com"})
payload = svid.token.split(".")[1]
claims = json.loads(base64.urlsafe_b64decode(payload + "=" * (-len(payload) % 4)))
print("iss:", claims["iss"])
print("sub:", claims["sub"])
print("aud:", claims["aud"])
print("lifetime (seconds):", claims["exp"] - claims["iat"])
PY
```